**Rewording every request as a command is tedious. Is there a one-time setting in the prompt that makes Claude act by default?**

Add a block to the system prompt. Current Claude models, including Claude 4.6 and later, follow instructions precisely and sometimes suggest changes without making them. This block shifts the default toward action:

```text
<default_to_action>
By default, implement changes rather than only suggesting them. If the user's intent is
unclear, infer the most useful likely action and proceed, using tools to discover any
missing details instead of guessing. Try to infer the user's intent about whether a tool
call (e.g., file edit or read) is intended or not, and act accordingly.
</default_to_action>
```

It asks for four behaviors: implementing changes, inferring the most useful action when intent is unclear, finding missing details with tools, and judging whether a file edit, read, or other tool call is wanted.